**Q: I've been building Claude Code plugins for a while. When does it make sense to reach for things like rate limiting, result caching or cross-event tracking in hooks?**

The advanced reference of the hook-development skill in the plugin-dev plugin (`references/advanced.md` in `anthropics/claude-plugins-official`) sets the condition in its conclusion: "Use these techniques when basic hooks are insufficient, but always prioritize simplicity and maintainability." It describes advanced hook patterns as enabling sophisticated automation while maintaining reliability and performance. The techniques it covers include multi-stage validation, caching of validation results, cross-event workflows, integration with external systems, and security patterns such as rate limiting. They are meant for cases that a basic hook can't handle, and the priority on simple, maintainable hooks still applies once they are in use.